For a look back at Claude tokens or spend from autumn 2025, a Claude Console organization turns to the Admin API's legacy pair, `GET /v1/organizations/usage_report/messages` and `GET /v1/organizations/cost_report`. Neither imposes an earliest date, though only Console organizations get both reports. The newer Usage and Cost Analytics API (beta) can't reach that far, since its required `starting_at` may not precede 2026-01-01 or lie more than 456 days in the past.